A Claude migration that clears its quality floor early in a cost-focused search never learns what the top model tier at high effort would have delivered, since the search avoids the most expensive combination. That number is usually wanted once. To get it, a developer runs one extra probe, choosing the top tier at high effort or the above-grid frontier tier at low effort. The plan labels it as the quality-reference cell, separate from the cost walk, and may omit it when budget is tight.